`--scale tunnel-client=2` is the Docker Compose option that starts a second tunnel client while you replace the connect token of a Claude Enterprise MCP tunnel. The second client reads the newly stored token. `OLD` captures the existing container's ID beforehand, and `NEW` captures the added one:

```bash
OLD=$(docker compose ps -aq tunnel-client)
docker compose up -d --no-deps --no-recreate --scale tunnel-client=2 tunnel-client
NEW=$(docker compose ps -aq tunnel-client | grep -v "$OLD")
```

Run these in the deployment directory, in the same shell as the other steps.